Speed and safety for the entire software industry, with AI making development faster without giving up security, is the aim that Anthropic's case study attributes to one Claude customer. Two innovations serve that aim: organizational memory features, then being developed to learn non-obvious facts about a codebase from developers' comments and decisions, and an open-source Model Context Protocol (MCP) tool through which AI assistants check their generated code for vulnerabilities. The company pursuing both is the cybersecurity firm Semgrep.